**Q: I came across OnChainDiligence in the Claude marketplace. What is it for?**

OnChainDiligence is listed in the Claude marketplace on claude.com, where it has an "Add to Claude" option. Its listing describes it as "independent evidence and reconciliation infrastructure for autonomous-agent payments," meaning payments that software agents make on their own. The listing gives it a role at two points in time. Before execution, it is used to inspect an autonomous payment. Afterward, it is used to independently verify the evidence. The listing's one-line summary reads: "Inspect autonomous payments before execution and independently verify evidence afterward."